A ferry operator's timetable-notice agent is getting its own API key in a newly made workspace. The TypeScript service prints a browser link for each run with `default` hard-coded in the path, and the developer hopes to read the correct value from the creation response.

That response can't supply it: a Claude Managed Agents session response includes no workspace field. In the Anthropic Console trace URL, the live view of a session's tool calls and messages, the workspace segment must be the workspace that the API key belongs to. `default` works only when the key belongs to the organization's Default workspace. Any other workspace needs its workspace ID, which is visible in the Console URL bar and can be stored as a config value alongside the API key.

```ts
// workspaceId comes from the service's own config; session is the created session
console.log(`https://platform.claude.com/workspaces/${workspaceId}/agents/sessions/${session.id}`);
```